**Credential for scripting EFS storage setup**

*Which credential do the Admin API calls for customer-owned storage take? And can I generate it once and keep it in config?*

Use an access token with the `org:admin` scope. That applies to every Admin API request for setting up customer-owned storage, the Enterprise Frontier Safeguards (EFS, beta) feature that keeps a workspace's Sealed Safety Data in a bucket in your own cloud account. The account that owns the token must also have the admin role.

A token saved once won't last, because it is short-lived. When a request returns a 401 error, get a new token. Write your script so that the token is easy to replace, for example by reading it from `ANTHROPIC_AUTH_TOKEN`.